A game developer built a narrow helper in Claude Code that only reads shader files and runs a few commands. He named no skills in its definition, so he was surprised to watch it invoke one from a plugin halfway through a task.

The `skills` field of a custom subagent controls which skills are preloaded into its context at startup. It doesn't control which ones the subagent can access. Without the field, the subagent can still discover and invoke project, user and plugin skills through the Skill tool while it works.

To stop skill use entirely, remove that tool. One way is a `tools` list that omits `Skill`:

```yaml
---
name: shader-inspector
description: Inspects shader files
tools: Read, Bash
---
```

The other way is to add `Skill` to the subagent's `disallowedTools` field.